**SWA tokens expire quickly. How does the Anthropic SDK always have a valid one, and what's the risk in that design?**

With Idira Secure Workload Access (SWA) and Claude's Workload Identity Federation, the file-based setup hands renewal to spiffe-helper. It fetches a JWT-SVID (the short-lived JWT carrying a SPIFFE ID) from the SWA Agent, writes it to a file, and replaces it before expiry. The Anthropic SDK reads that file.

The risk is the file itself. Any process able to read it can call the Claude API as your workload, so make it readable only by your workload.

The alternative is a token provider, a function passed to the SDK that fetches the JWT-SVID in your code and keeps it in memory. It needs a third-party SPIFFE library and isn't available in every language.